**Q: Why doesn't `list_sessions()` in Python show the sessions sitting in my external store?**

The standalone functions in the Python Claude Agent SDK, `list_sessions()` among them, read local session files. To work with a `SessionStore`, the adapter that mirrors transcripts to your backend, use the store-backed functions, each of which takes the store as an argument.

For reading:

* `list_sessions_from_store()`
* `get_session_info_from_store()`
* `get_session_messages_from_store()`
* `list_subagents_from_store()`
* `get_subagent_messages_from_store()`

For making changes:

* `rename_session_via_store()`
* `tag_session_via_store()`
* `delete_session_via_store()`
* `fork_session_via_store()`

In your case, `list_sessions_from_store()` is the replacement. This differs from the TypeScript SDK, where the same function, such as `listSessions()`, switches to the store when given a `sessionStore` option.